Hana is planning queries for a law firm's Claude usage report and wants to combine a matter label on chats with Project-level breakdowns. She knows tags sit outside the 5-dimension cap, so she assumes that they cost nothing.

On the Claude API's beta endpoint `GET /v1/organizations/analytics/usage`, a `tags.claude_apps[<key>]` entry in `group_by[]` still affects the date-range limits, which can fall below 31 days and make `ending_at` required. For those limits, one such key counts as grouping by Project. Beside `claude_project_id`, it needs daily time buckets or none, so hourly or per-minute buckets are out. Beside a Project tag (`tags.claude_project[<key>]`) or another `tags.claude_apps[<key>]` key, it counts as another dimension for the date-range limits, though not toward the 5 dimensions.

Tag grouping gets a 400 for a parent organization's key or where these tags can't be used. Calls need a `read:analytics` or Admin API key; HIPAA-readiness organizations get a 400.